Auxi is a plugin in the Claude marketplace for working on PowerPoint presentations through auxi. The plugin has two parts. One is the auxi connector, which links Claude to auxi and its tools. The other is a skill, a set of instructions that teaches Claude which auxi tool answers which request. For most of those tools, the auxi add-in must be running in PowerPoint.